Omar is cleaning up after a finished pilot and finds that Terraform refuses to tear down a Claude Managed Agents environment. This is the default behavior of the `anthropic_beta_environment` resource in the Anthropic Terraform provider, which is in public beta. Its `deletion_protection` argument defaults to `true`, and while it is `true`, Terraform refuses to destroy or replace the environment, since either action deletes it.

Getting past the guard takes two steps, in order. First Omar sets the argument to `false` and applies that change:

```terraform
resource "anthropic_beta_environment" "example_beta_environment" {
  name                = "python-data-analysis"
  deletion_protection = false
}
```

Only after that apply can he destroy the environment. The same order holds for a replacement: the change to `false` has to be applied first.